**What a click on an action passes to the parent**

When a user clicks an action in the chat interface of the Claude Agent SDK email-agent demo, the button hands one value to its caller: the `instanceId` of the agent-created action that it displays. The caller supplies that action as `action: ActionInstance`, supplies the callback as `onExecute: (instanceId: string) => void`, and may add `loading?: boolean`. In the demo's Actions Specification (v2), the component with this contract is `ActionButton` in `client/components/ActionButton.tsx`.

```typescript
export function ActionButton({ action, onExecute, loading }: ActionButtonProps) {
  return (
    <button onClick={() => onExecute(action.instanceId)} disabled={loading}>
      {loading ? "..." : action.label}
    </button>
  );
}
```